**The `activity_types[]` query parameter**

`activity_types[]` is an optional array query parameter of `GET /v1/compliance/activities` in the Claude API's Compliance API. It filters the returned activities by type. More than 700 types exist, and the response `data` schema lists the additional fields that each type returns. A request that uses `activity_types[]` cannot also use `exclude_activity_types[]`.

```
GET /v1/compliance/activities?activity_types[]=api_key_created
```